Re-enabling an Anthropic telemetry destination that the API has disabled is done in the Console or through the API. Running `terraform apply -replace` yields an enabled destination too, with a risk: the old destination is deleted first, and if the API then refuses the new one, export stops. Terraform itself never changes whether a destination receives deliveries. That status is reported in the `state` attribute of items from `anthropic_telemetry_destinations`, a data source in the Anthropic Terraform provider.